# Planning questions before adopting Claude Code on Claude Platform on AWS

Claude Platform on AWS is the Anthropic-operated Claude API with AWS authentication, IAM access control, and AWS Marketplace billing.

**What has to exist before we configure Claude Code?**
You need an active subscription through AWS Marketplace, plus a workspace in the Anthropic organization linked to your AWS account and that workspace's ID. You also need a way to authenticate: an IAM principal permitted to invoke the Anthropic service, or an API key scoped to the workspace.

**What does SigV4 authentication add to that list?**
SigV4 signs requests with AWS credentials, so those credentials must be available in the environment, in `~/.aws/credentials`, or from an attached IAM role.

**Must every machine have the AWS CLI?**
No. Only the SSO login flow requires it.

**Will every Claude Code feature behave as it does elsewhere?**
No. On Claude Platform on AWS, some Claude Code features are unavailable and others work differently, so check the ones your team relies on.

**Some of our developers work in the Claude Desktop app. Can they use the platform?**
Yes, in the app's **Code** tab. The route is a deployment of Claude Desktop on 3P with Claude Platform on AWS.

**If we choose workspace API keys, how should developers handle them?**
A workspace API key is long-lived, so give it the same care as any other production credential. Instead of exporting `ANTHROPIC_AWS_API_KEY` globally, a developer can put it in the `env` block of the Claude Code user settings file, which scopes the key to that machine.